**What -1 means in a line range**

A handler for Claude's text editor tool in the Claude Messages API may receive a pair such as `[24, -1]`. The -1 in the second position stands for the end of the file, so the pair requests everything from line 24 onward, counting the top line as 1.

```json
{"command": "view", "path": "primes.py", "view_range": [24, -1]}
```

Directory listings have no use for the pair, since it applies to files alone. This start-and-end array is `view_range`, an optional parameter of the `view` command of `str_replace_based_edit_tool`.